A Windows developer preparing to test MCP tunnels on Claude Platform has one extra installation: OpenSSL, version 1.1.1 or newer, with `openssl` findable on `PATH`. On macOS and most Linux distributions the tool is already present. Whatever the operating system, the machine also needs outbound internet access, Docker and Docker Compose, and the developer's Claude Console role must be able to manage MCP tunnels. These make up the quickstart's requirements for the research preview feature.